A property-management app has one thread pool for background chores such as sending rent reminders. The developer handed that pool to the Claude client too. After the app closes the client at the end of a drafting job, the reminders stop going out.

In the Anthropic Java SDK, `completionExecutor` (a builder method in the latest SDK version) sets the executor that starts async requests, processes responses and runs chained callbacks. If that executor is an `ExecutorService`, closing the client shuts it down. The reminder code lost its pool that way.

The executor should be created for the client and shared with nothing else, neither other clients nor the rest of the application:

```java
AnthropicClientAsync client = AnthropicOkHttpClientAsync.builder()
    .fromEnv()
    .completionExecutor(Executors.newCachedThreadPool())
    .build();
```

The reminders keep their original pool, which closing the client no longer touches.